**A Foundry gateway that expects a bearer token**

An LLM gateway in front of Microsoft Foundry (the proxy your organization operates between Claude Code and the provider) may expect its credential in an `Authorization: Bearer` header. The usual variable, `ANTHROPIC_FOUNDRY_API_KEY`, makes Claude Code send `x-api-key` instead. To get the bearer form, put the credential in `ANTHROPIC_FOUNDRY_AUTH_TOKEN`. Should the two variables both have values, the auth token wins over the API key.

```powershell
$env:ANTHROPIC_FOUNDRY_AUTH_TOKEN = "your-gateway-token"
```